To examine a company's fundamentals inside Claude, including its financial statements, earnings per share (EPS), price-to-earnings (P/E) ratio, market capitalization and dividend yield, a user can turn to a marketplace plugin whose tool list contains `BALANCE_SHEET`, `CASH_FLOW` and `COMPANY_OVERVIEW`. These tools belong to the Alpha Vantage MCP Server, which pulls that company data.